Descript's session "Evals for subjective, stateful agents," given at Anthropic's Code w/ Claude 2026 conference, covered an evaluation (eval) system that the team built. According to the session description, the system is rubric-driven and replayable, and it was built from real user projects. The description lists five signals that it produces: quality, cost, latency, error and token. It reports that these arrive in under 6 hours per model change.